The larger the share of a prompt that is missing from the cache, the more the model has to read before a Claude API response can start. That reading adds to a baseline delay set by the choice of model, and the sum of the two is time to first token (TTFT). A developer might conclude that caching always yields a noticeably quicker start, but the seconds it saves are sometimes too few to detect.